**Q: I'm building a little dashboard in Go for a self-hosted environment. I'd like queue stats at the top and the individual work items underneath. Is that one Anthropic SDK call or two?**

It takes two calls, both under `client.Beta.Environments.Work` in the beta namespace of the Anthropic Go SDK. `Stats` sends GET /v1/environments/{environment_id}/work/stats and returns `*anthropic.BetaSelfHostedWorkQueueStats`. `List` sends GET /v1/environments/{environment_id}/work and returns a paginated `*pagination.PageCursor[anthropic.BetaSelfHostedWork]`.

```go
// query is an anthropic.BetaEnvironmentWorkStatsParams
stats, err := client.Beta.Environments.Work.Stats(ctx, environmentID, query)

// params is an anthropic.BetaEnvironmentWorkListParams
page, err := client.Beta.Environments.Work.List(ctx, environmentID, params)
```

Each takes the environment ID as the string argument after `ctx`.